On Monday morning, several teams at an insurance software firm report the same thing to their administrator, Farid: Claude isn't picking up any new pull requests, in any repository.

When PR Steward fails to start everywhere, usage credits are worth checking. PR Steward is the Claude feature that pushes commits to address review feedback and attempts to fix failing checks, and usage credits pay for its work. With none left to spend, it doesn't start.

Farid can confirm this at **Organization settings > Claude Ship**. If credits have run out, the page shows **Steward cannot start on pull requests**. The fix is to add usage credits or to raise the limit on the **Usage** page, found at **Organization settings > Usage**. If Farid has only the Claude Ship Admin permission, an Owner is the person to ask for usage credits.